**Workflow run and deployment approvals in Claude Tag**

Approving a GitHub Actions workflow run that's waiting on approval, or approving its pending deployments, is outside what Claude Tag can do as the Claude GitHub App. If Claude is asked to do it, the request is refused with a `403`. Such an approval releases a checkpoint that GitHub inserted for a person, so a person should give it from the repository's **Actions** tab on github.com.